To control plugin access for one group in a Claude Enterprise organization, first find the group's ID with `GET /v1/organizations/rbac_groups` (scope `read:rbac_groups`). The ID begins with `rbac_group_`, and the group must be visible to your organization there, or an attempt to set its value fails with `404`. To address everyone, use the word `organization`. The Plugins API rejects anything else with `400`. Either value goes into the `{target}` segment of `/v1/organizations/plugins/{plugin_id}/installation_settings/{target}`.